`Agent(claude-for-financial-advisors:source-extract)` is the call that the alts-brief skill in Anthropic's Claude for Financial Advisors plugin uses for its data reads. Claude makes one call per platform, all in a single message, each in the foreground with `run_in_background: false` so that every result returns within the turn. There are five reads: iCapital, Addepar and CAIS for the alternative-investments book, and Orion Connect and Envestnet for the liquid book. Addepar serves both steps, so the liquid-book fields are added to its read.